**A stopped workflow that's still showing**

If you stopped a dynamic workflow in Claude Code and it still appears in the task panel under the input box, some of its agents' processes haven't finished exiting. The entry stays until they do. Issuing the stop once more makes Claude Code re-signal the processes that remain. You can manage any run that has started by expanding its progress line in that panel, or by opening the `/workflows` view.